"Keeping recent turns" is a way to run compaction on demand, the beta Claude API feature in which an application requests a server-written summary. The summary then covers only the older turns, and the last few reach Claude word for word. Compaction at a token threshold, also in beta, arrives at the same outcome by another route: pause after compaction and reinsert the turns.